Nadia logs token counts for a translation agency's cost report. Since one call can now involve several requests behind the scenes, she wonders whether she has to add them up herself, and a few logged turns look too small.

With `BetaAutoResumeMiddleware`, the Anthropic Ruby SDK's beta middleware that sends further requests to finish a turn that stopped early, the response's `usage` is already the total of the turn. There is one exception. If more than one model served the turn, `usage` covers only the last model, while `usage.iterations` covers them all.

```ruby
message.usage             # total of the turn; last model only if several served it
message.usage.iterations  # covers all models that served the turn
```

For turns served by several models, Nadia's report therefore reads `usage.iterations`.